Over two years, a university research computing group has enrolled its organizations in several Anthropic access programs, tracked in a spreadsheet nobody fully trusts. Now it wants to add a beta for an internal grant-drafting assistant on Claude Platform on AWS and is guessing whether the enrollments conflict.

Guessing isn't needed. Enterprise Frontier Safeguards (EFS), the beta in question, can't be combined with some Anthropic access programs. The way to find out is to tell the Anthropic account team or Anthropic support which programs each of the group's organizations uses.

One combination is known to work: EFS can be used together with the Cyber Verification Program, so an organization enrolled in that program doesn't have to leave it. For the other rows in the spreadsheet, the group should ask before accepting the EFS terms.